**Exactly which chores does the Python SDK's session tool runner take over in Claude Managed Agents? I need to know before I refactor.**

It takes over three. The runner, created with `client.beta.sessions.events.tool_runner(...)`, executes the custom tool calls that are allowed, sends each result back to the session, and reconnects. Custom tools are the ones you declare on the agent with `"type": "custom"` and implement in your own code.

```python
runner = client.beta.sessions.events.tool_runner(session.id, tools=[run_tests], max_idle=None)
```

Here `client` is an `AsyncAnthropic()` instance and `run_tests` is your tool function. Upgrade the `anthropic` package to the latest release before the refactor, because an older runner can execute a call that was denied. Confirmations and the agent's messages stay outside the runner, so your event loop remains.